Two threads in one Claude Managed Agents (beta) session with async tools can hit the same kind of problem and get different outcomes. A subagent's thread has its scripts ended and their calls closed by the server, whereas the primary thread treats the problem as a stop. The failure with this split is the error raised when the Messages API can't accept an image, a document, a URL, or a file. For the subagent it arrives as an `exhausted` error, which is a `session.error` event carrying a `retry_status` of type `exhausted`.